**Which edits are safe in a bridge-inspection conversation?**

An inspection firm's assistant reasons through crack measurements while a vibration analysis runs as an async tool on the Claude Messages API. The developer wants Claude's earlier thinking to stay usable and lists three planned changes: posting progress updates, rewording an old measurement result, and tweaking the wait tool's entry.

Preserved thinking is supported with async tools, and it applies a prefix check to the earlier conversation. Running results (sent while the call is in progress) and late results (sent afterwards) pass, because they are new content at the end of the conversation. The progress updates are therefore fine. The other two changes are risky: editing a result that comes before a response with a thinking block can fail the check, and so can adding the wait tool entry or editing it. The outcome of a failed check depends on the model.